**We run Claude Managed Agents on our own self-hosted sandbox. The session says `requires_action`, but I've searched the events and there's nothing for me to approve or run. What is it waiting for?**

Nothing you can answer. Confirm first that there is no pending `agent.tool_use` or `agent.mcp_tool_use` event evaluated to `ask` (a call awaiting your approval) and no pending `agent.custom_tool_use` event. If the session went idle with `stop_reason.type` `requires_action` and none of those is outstanding, your self-hosted worker failed the work item it had claimed. The typical cause is an error mounting a memory store. That error is logged only on the worker host, so look at the logs there for the explanation.